Before concluding that a task is beyond the Claude models under test, feed the case's own known-good answer to the grader. Universal failure is usually better explained by a defect in the case than by real difficulty, and this quick run can expose it. Every case in an eval is expected to ship with one or more gold answers that the grader really accepts. The audit item that covers this is "Reference solution exists and passes".